Informatica Catalog Discovery is a plugin that appears in the Claude marketplace on claude.com. It takes the form of an MCP server, and its job is to let AI agents discover and explore enterprise data assets held in Cloud Data Governance and Catalog, which is abbreviated CDGC. The plugin's listing calls the server the AI agent's gateway to those assets.